# Lecture notes: unit length in Voyage AI embeddings

An embedding model reads text and returns a vector. In the same way as a generative model, it depends on a powerful neural network to capture semantic context and compress it. At Voyage AI, a provider that Claude developers can use because Anthropic offers no embedding model, researchers optimize components such as architecture, data collection, loss functions and optimizer selection. Today's topic is a property of the output: each vector is normalized to length 1.

Three measures are usable on these vectors. Cosine similarity is equivalent to the dot product when lengths are 1, and the dot product is computed faster. Euclidean distance produces a ranking identical to that of cosine similarity. The choice among the three therefore does not change which result comes first.

Truncation is where length needs attention. Matryoshka learning arranges representations from coarse to fine within a single vector, and Voyage AI models with multiple output dimensions generate embeddings of this kind. A stored vector can be shortened by retaining its leading dimensions. A small case shows what follows: (0.6, 0.0, 0.8) has length 1, while its first two entries, (0.6, 0.0), have length 0.6. The shortened vector has to be normalized again.

In Python with NumPy, going from 1024 dimensions to 256:

```python
import numpy as np

def to_256(embd):
    v = np.array(embd)[:, :256]
    row_norms = np.linalg.norm(v, axis=1, keepdims=True)
    if np.any(row_norms == 0):
        raise ValueError("Cannot normalize rows with a norm of zero.")
    return v / row_norms
```

Each row is divided by its Euclidean norm. The guard covers cases like (0.0, 0.0, 1.0) cut to two entries, where the norm is zero and division is impossible.